`client.beta.organization.claude_tag.bundles.domains.create` in the Python SDK, called with `action={"type": "allow"}`, adds an allow entry to a Claude Tag Bundle so that Claude can reach the listed hosts. By default the entry permits only `GET`, `HEAD`, and `OPTIONS` requests on port 443. The method is part of the Claude Tag API, in beta for Claude Enterprise organizations only.

```python
client = anthropic.Anthropic()

domain = client.beta.organization.claude_tag.bundles.domains.create(
    "capp_011CZkZjLP1cWxj5EtMmdgbq",
    match={"hosts": ["status.example.com"]},
    action={"type": "allow"},
)

print(domain.id)
```